A film subtitling studio tuned its prompts on the previous generation of Claude and wants to rerun its sample scenes on those models before changing anything. The developer needs the exact model names from that generation for a test script.

The Claude Messages API supports six Claude 4-series models. Four are Opus models: `claude-opus-4-8`, `claude-opus-4-7`, `claude-opus-4-6` and `claude-opus-4-5-20251101`. The other two are `claude-sonnet-4-6` and `claude-haiku-4-5-20251001`. The two 4.5 identifiers end in a date, and the rest do not. In the Python SDK, each one goes in `model`:

```python
for name in [
    "claude-opus-4-8", "claude-opus-4-7", "claude-opus-4-6",
    "claude-opus-4-5-20251101", "claude-sonnet-4-6",
    "claude-haiku-4-5-20251001",
]:
    print(anthropic.Anthropic().messages.create(
        model=name,
        max_tokens=1024,
        messages=[{"role": "user", "content": "Shorten this subtitle: We really ought to be going now."}],
    ))
```

Claude Opus 4.5 is deprecated on Anthropic-operated platforms, which the studio should weigh before depending on it.